The header `anthropic-dangerous-direct-browser-access` must be set to `true` before the Claude API accepts a cross-origin (CORS) request sent directly from a browser:

```
anthropic-dangerous-direct-browser-access: true
```

The Claude TypeScript SDK sends it when `dangerouslyAllowBrowser` is `true`. Working this way exposes the key, since anyone using the page can read a credential in its code. The header also can't get past settings that block browser requests, such as legacy zero data retention (Legacy ZDR) and HIPAA readiness.